A failed first attempt left a translation agency's cluster with extra Secrets. The developer had swapped the signer and key behind its glossary assistant, repeated a step under another Secret name, and now wants to clear the leftovers safely.

This cleanup is the last step of replacing your own certificate authority (CA), meaning a CA and key that you supplied, for a Claude Enterprise MCP tunnel on Helm. It comes after the tool-call test passes and an Owner has revoked the old CA.

In each cluster, delete the old CA's Secret, using the name that you recorded from `certificates.caSecret` before changing that value. Also delete any unused new Secret left by the repeated step.

Two Secrets must stay: the `mcp-tunnel` Secret and the one that `certificates.caSecret` names now. Read the current value in `values.yaml` before deleting anything.